# Troubleshooting Claude Motion: Access, Lost Animations, and Sharing

Claude Motion creates short animations in Claude. These entries cover common sticking points.

## "I can't use Claude Motion."

Check the plan first. Claude Motion is a beta feature for Team and Enterprise plans.

- **On an Enterprise plan,** the feature begins switched off. An owner has to turn it on in **Organization settings > Artifacts**. Enterprise owners can also use custom roles to limit it to specific groups, so it may be on for the organization but not for your group.
- **On a Team plan,** it begins switched on, but an owner can turn it off in the same settings page.

In either case, the people to contact are your organization's Owners or Primary Owner, who control the setting at claude.ai/admin-settings/artifacts.

## "I want to begin from a template instead of a chat."

An animation is an artifact made from the Motion template, and you can start one where artifacts are kept:

1. Open the **Artifacts** tab.
2. Pick a Motion template.
3. Describe the animation you have in mind.

## "I made an animation and can't find it."

Look in the **Artifacts** tab. All the animations you create are saved there.

## "My teammate can't see my animation."

This is the expected starting state. A new animation is private to the person who created it. To give someone else access, open the animation and click "Share."